**I only want one fallback model. Can I pass its name as a plain string?**

*Something like `"fallbacks": "claude-opus-5"`.*

No. For server-side fallback on the Claude API, `fallbacks` takes either the string `"default"` or a list of entries. Every other string is rejected with a 400 `invalid_request_error`:

```text
fallbacks: Input should be a valid array
```

Use a one-entry list, naming one of the requested model's permitted fallback models:

```json
"fallbacks": [{"model": "<permitted fallback model>"}]
```

The identical message has a second cause. Sending `"default"` under the beta `server-side-fallback-2026-06-01` fails this way too. In that case, send `server-side-fallback-2026-07-01` or keep the beta you have and supply a list.